A second cache-write charge is avoided when the Claude SDK resends a refused, cached conversation to a backup model. The mechanism that prevents the charge is fallback credit, and the developer doesn't have to redeem it manually in this setup. The SDK's retry middleware takes care of redemption as part of the retry. That middleware is client-side fallback, available in beta for the SDK's beta Messages methods.